`textBlock.text()` supplies the text that the Anthropic Java SDK quickstart prints from a Claude response. It is the inner of two calls with the same method name. The outer one, `block.text()`, is made on each content block from `message.content()` and is chained to `.ifPresent(...)`. The lambda passed there receives `textBlock`, and its own `text()` result goes to `IO.println`.

```java
for (var block : message.content()) {
    block.text().ifPresent(textBlock -> IO.println(textBlock.text()));
}
```